**How do I see which external keys my organization has set up in the Claude API?**

*I just took over admin duties for our Anthropic organization and was told we have some external keys configured. Is there an API call that shows them?*

Yes. The Claude API has a List External Keys endpoint for this. Send a `GET` request to `/v1/organizations/external_keys`, and it returns the external key configs that belong to the caller's organization.

```bash
curl https://api.anthropic.com/v1/organizations/external_keys \
    -H 'anthropic-version: 2026-10-21' \
    -H "Authorization: Bearer $ANTHROPIC_API_KEY"
```

The configs arrive in the `data` array of the response. Results are paginated, so if `next_page` isn't null, more configs remain to be fetched.